After three weeks of back-to-back vendor meetings, Farhan, a wedding planner, cannot remember whether he promised the caterer a final headcount or whether the decorator agreed to move the setup time. He wants to ask a question and get the answer from his own past conversations.

Vylo, a product in the Claude marketplace that records meetings and writes English notes, addresses this once it is connected to Claude. Its listing says the connection lets users ask about their own conversations, and it names three kinds of question: "what was said, what you agreed to, and what you still owe someone." Farhan's doubts fit those categories. With his meetings recorded in Vylo, he uses "Add to Claude" on the Vylo listing and then asks Claude what the decorator said, what he agreed to, and what he still owes the caterer.